**Q: My background Claude Code session on Fable stopped with "the prompt to confirm went unanswered". How do I get that prompt back?**

Send another prompt in the place where the session runs, meaning the terminal or the application hosting it. The Fable usage-credits consent prompt reappears, and you answer it there. Because yours is a background session, attach to it from the agents view first, then send the prompt.

A second route exists if Remote Control is connected to a terminal session. In that case you can reply from your device and answer the consent prompt if it appears there. If it doesn't show up on the device, go to the terminal where the session is running and answer it in that terminal.